An IT administrator at a logistics firm wants to rename the GitHub entry from "GitHub" to "Company GitHub" and wonders whether sixty people will have to sign in again. A colleague asks how to remove the saved sign-in from his laptop.

Both questions concern the token of the local GitHub connector, the built-in server in Claude Desktop on third-party inference. When the `managedMcpServers` entry has a `clientId`, users sign in through GitHub's device flow, and the resulting token is stored encrypted on the device. Claude Desktop reuses it until it is revoked or the admin changes the entry's `name`, `host`, `clientId`, or `scope`. A rename therefore ends the reuse of existing tokens. The colleague clicks **Disconnect** in connector settings, which deletes the token. If GitHub issues the app tokens that expire, Claude Desktop renews them without a new sign-in.